To have libraries such as pandas, numpy, scikit-learn and express already installed when an agent first uses its sandbox, declare them in the cloud environment's configuration. Claude Managed Agents (beta) runs the installers alphabetically, starting with apt, then cargo, gem, go and npm, and ending with pip. The field that holds the lists is `packages`, shown here as an entry of `config` in Python:

```python
"packages": {
    "pip": ["pandas", "numpy", "scikit-learn"],
    "npm": ["express"],
},
```

With `limited` networking, `allow_package_managers` must also be `true` in `networking`.